**Q: When I ask my app a question and it answers using an MCP tool, what goes on behind the scenes, step by step?**

For an application with its own Model Context Protocol (MCP) client, there are five steps:

1. The application uses the MCP client to get the available tools from the MCP server.
2. It sends those tools to Claude together with your question.
3. Claude decides which tool to use.
4. The application uses the MCP client to execute that tool.
5. The result is returned to Claude, which then responds to you.

The client, the part that connects application code to the server, appears in steps 1 and 4. In the Claude Academy course "Introduction to Model Context Protocol", a question about `report.pdf` follows this path with the `read_doc_contents` tool.